**Controlling the `opusplan`, `opus` and `sonnet` aliases in Claude Code**

Claude Code has short model names, called aliases, including `opusplan`, `opus` and `sonnet`. On August 22, 2025, version 1.0.88 gave users control over those three aliases, and it also moved Bedrock's default Sonnet model to Sonnet 4. The alias control came through a pair of new variables:

```
ANTHROPIC_DEFAULT_SONNET_MODEL
ANTHROPIC_DEFAULT_OPUS_MODEL
```